**Q: My app asks Claude to summarize a long text, then the user asks for tweaks. Claude already read that text a moment ago, so the second request only processes the new instruction, right?**

Not without prompt caching. In a conversation with Claude, the follow-up request includes three things: the original user message, Claude's previous response and the new follow-up message. In your app, that is the "Summarize this long text" message with the full text, Claude's summary, and the user's request for changes.

Without prompt caching, Claude throws away its input processing after each response. It therefore has to reprocess the original message all over again, even though it analyzed the exact same content moments earlier. Prompt caching avoids this by saving the processing work from the first request so the follow-up can reuse it.